**Q: Our team likes to label every piece of infrastructure with lots of tags. I assume I can put as many labels as I want on an Anthropic vault in Terraform?**

No, there is a cap. On the `anthropic_beta_vault` resource of the Anthropic Terraform provider, labels go in the optional `metadata` argument, a Map of String that attaches arbitrary key-value metadata to the vault, the object that stores credentials for agents during sessions. The contents are up to you, but three limits apply: at most 16 pairs, keys up to 64 characters, and values up to 512 characters. A single pair looks like this:

```terraform
resource "anthropic_beta_vault" "example_beta_vault" {
  display_name = "Example vault"
  metadata     = { environment = "production" }
}
```